**`identity_token_provider` for EKS pods (Python)**

`identity_token_provider` is the argument of `WorkloadIdentityCredentials` that tells the Anthropic Python SDK where its identity token comes from. For Workload Identity Federation in an EKS pod, it receives an `IdentityTokenFile` pointing at the projected token. The SDK takes care of exchanging and refreshing, and the application goes on to call `client.messages.create(...)`.

```python
import os

import anthropic
from anthropic import IdentityTokenFile, WorkloadIdentityCredentials

client = anthropic.Anthropic(
    credentials=WorkloadIdentityCredentials(
        identity_token_provider=IdentityTokenFile(
            "/var/run/secrets/anthropic.com/token"
        ),
        federation_rule_id=os.environ["ANTHROPIC_FEDERATION_RULE_ID"],
        organization_id=os.environ["ANTHROPIC_ORGANIZATION_ID"],
        service_account_id=os.environ["ANTHROPIC_SERVICE_ACCOUNT_ID"],
        workspace_id=os.environ.get("ANTHROPIC_WORKSPACE_ID"),
    ),
)
```